**When a workflow fits on Claude Platform**

A workflow is a set of requests to Claude that run in an order the developer's code sets. It fits once a single request falls short and the task splits cleanly into fixed steps that can be written down before the first input arrives. A workflow no longer fits when the steps can't be listed ahead of time. One example is a support reply for which Claude must look up the customer's order, and what it checks next depends on what it finds there.